**Why a solver checking its own work can be misled**

A verifier that reads the reasoning behind a solution leans toward agreeing with that solution, and self-verification gets fooled as a result. That claim comes from the README of a Claude Code plugin for competition math, which names it as the problem the plugin addresses. The plugin is math-olympiad, a solver with adversarial verification in Anthropic's `claude-plugins-official` marketplace.